**Are the quiz cards from claude.ai on the phone apps yet?**

Yes. Anthropic's claude.com changelog entry "Quiz, translation, and link cards on mobile" announced that the Claude apps for iPhone and Android can answer with quiz, translation, and link cards like the ones on claude.ai. All three card types came to both mobile apps. The entry described the cards as rolling out when it was published. Its example image shows a quiz card in the Claude iPhone app, with the wrong pick marked in red and the right answer, Oxygen, marked in green.